**Coming from jq: does the `ant` CLI have anything like `jq -r`?**

It does, under the same letter. In the Anthropic CLI (`ant`), `-r` (long form `--raw-output`) follows jq semantics: if the transformed result is a string, it prints without quotes. Pair it with `--transform`, which picks a field by GJSON path, to capture a single scalar value:

```sh
AGENT_ID=$(ant beta:agents create --name "My Agent" --model '{id: claude-sonnet-5-6}' \
  --transform id --raw-output)
```

`AGENT_ID` then holds the bare ID. The unquoting applies only to string results. Also note that the interactive `explore` view, which list commands open at a terminal when `--format` is absent, ignores `-r` on lists and streams.